Library volunteers noticed that overdue fines were being waived the moment the lending agent asked, even after the developer had put a rule on that tool. Her handler executed every request it received.

In Claude Managed Agents (beta), the application runs custom tools itself, so it must honor the permission policy's outcome. Each call carries `evaluated_permission`, and the handler branches on it before executing:

| Value | What the application does |
| --- | --- |
| `allow` | Run the tool and send the result. |
| `ask` | Approve or deny first with a `user.tool_confirmation` event, and run the tool only if approved. |
| `deny` | Skip the call. The agent receives a tool result saying it was denied. |

One further case needs a skip: a call that closed before the application ran it, such as after an interrupt. Without these checks, an application can run denied calls or calls still awaiting approval.